Two divisions of a food-packaging group each want staff to use an internal recipe-costing server from claude.ai. The European division runs everything on Kubernetes. The smaller Canadian division has one Linux server and no plan to operate a cluster. The architect asks whether both must adopt the same setup.

They don't have to. The feature is the Claude Enterprise MCP tunnel, which adds a private Model Context Protocol (MCP) server to claude.ai as a custom connector. Its stack, a few containers from Anthropic's published images, can be deployed in two ways, chosen by where it runs:

- On Kubernetes, deploy it with Helm.
- On a Linux host, deploy it with Docker Compose.

The European team follows the Helm setup guide and the Canadian team follows the Docker Compose one. Each guide finishes with a running tunnel and a tested connector.